**Q: So Claude Tag watches every Slack channel it's in equally closely, all the time?**

No. Anthropic's August 13, 2026 description of Claude Tag, which adds Claude to Slack channels, says Claude also knows when to stop paying attention, similar to how people navigate Slack. It follows a few channels closely and pays less attention to others until someone tags it in. If Claude keeps concluding, message after message, that it has nothing to add in a particular channel, it goes to sleep there. A sleeping Claude is still reachable, since an @-mention wakes it instantly.